**I'm new to Zoom's Conference Room Connector. How do I list the Cisco and Polycom rooms we manage, and how do I refer to just one of them?**

Managed rooms fall under the Cisco/Polycom Rooms tag of the Zoom Conference Room Connector API. As listed in the Zoom plugin's reference in Anthropic's knowledge-work-plugins repository, `GET /crc/managed_rooms` lists them (`ListManagedRooms`) and `POST /crc/managed_rooms` creates one (`CreateaManagedRoom`). A single room is addressed by its device ID:

```
GET    /crc/managed_rooms/{deviceId}    GetaManagedRoom
PATCH  /crc/managed_rooms/{deviceId}    UpdateaManagedRoom
DELETE /crc/managed_rooms/{deviceId}    Deleteamanagedroom
```

GET fetches the room, PATCH updates it and DELETE removes it. The names on the right are operation IDs, and their capitalization varies, so copy them as written. Together these make five operations.